**Q: What does Claude actually do in Outlook? I picture it looking at one email and spitting out a generic reply.**

It draws on more than the single message. Claude in Outlook, one of the four apps where Claude appears as a Microsoft 365 add-in, triages incoming mail using context from the rest of your work. When it drafts a reply, the draft reflects prior threads, calendar context and recent decisions. Because one Claude conversation can carry context across the Microsoft 365 apps, a memo in Word can also act as the source for a draft Outlook reply.